After typing several hosts and addresses by hand into her Claude Code settings, Noor runs a health check and sees a line she doesn't recognize:

```text
Sandbox network domain entries have unreliable spellings
```

The message comes from `claude doctor`, and it concerns the domain entries configured for Claude Code's sandbox network, such as those in `sandbox.network.allowedDomains`, the list of domains that sandboxed commands may reach without a prompt. She doesn't need to guess at a correction: when `claude doctor` reports this, it also prints a fix, and the right step is to apply that fix.

For reference while editing, each entry is a domain, a wildcard pattern such as `*.example.com`, or an IP literal, with an optional `:port` suffix. IPv6 literals go in brackets, as in `"[::1]"` or `"[::1]:443"`.